A cloud storage administrator sees that a bucket which used to fill daily with Claude prompts and completions has received nothing since Thursday. His team insists that nobody edited the storage settings, though someone did tidy up old workspaces that week.

The bucket belongs to External Storage. In the Claude Compliance API's activity feed, `platform_workspace_external_storage_attached` records External Storage being attached to a workspace. Once the attach takes effect, the prompts and completions Anthropic retains from the workspace go to the storage's bucket. `platform_workspace_external_storage_detached` records a detach, caused by an update that cleared or changed the workspace's storage, or by archiving the workspace. The cleanup could therefore explain the silence. He adds the archive type to the `activity_types[]` filter:

```http
GET /v1/compliance/activities?activity_types[]=platform_workspace_external_storage_attached&activity_types[]=platform_workspace_external_storage_detached&activity_types[]=platform_workspace_archived
```